**Q: Am I right that in Anthropic's earnings-night setup the analyst still reviews the note, and the agent only prepares a draft?**

Yes. In the workflow described in Anthropic's guide "The AI investment firm," a scheduled agent does the preparation overnight and the analyst takes over in the morning. The agent reads the earnings release, the transcript and the filings through connectors, its links to data systems. It compares the results with consensus and with the team's own model, updates that model, and drafts a first-take note. The analyst starts the day with a marked-up model and a note to review and edit before the market opens.